# Scenario: an MCP server switches authorization servers

A Model Context Protocol (MCP) client has worked with one server for months, using credentials issued by authorization server A. The operator then moves to authorization server B. This account follows a client that conforms to the 2026-07-28 revision of the specification.

The client starts by fetching B's metadata. It builds the discovery address with the suffix `oauth-authorization-server`, the RFC 8414 default that SEP-2351 specified for MCP.

Next it consults its credential store. The store is indexed by issuer identifier, as SEP-2352 requires for persisted credentials, and it has no entry for B. The entry for A is no substitute, because credentials belong to the authorization server that issued them and MUST NOT be reused elsewhere. A change of authorization server means that the client MUST re-register.

Server B does not support Client ID Metadata Documents, so the client falls back to Dynamic Client Registration. The revision deprecated that mechanism but left it available for this case. The registration request names an appropriate `application_type`, which SEP-837 required of MCP clients so that OpenID Connect redirect URI conflicts are avoided.

Some days later the client meets the step-up authorization flow, in which a server challenges for further scopes. The client had requested a read scope earlier, and the challenge names only a write scope. The server is within the rules, since it is not required to include previously granted scopes in a challenge. Following SEP-2350, the client requests the union of the two sets, which here means both read and write.